**Does it matter if I tell Claude who's reading the impact report? The data's the same either way.**

It matters, because the same data tells a different story depending on who needs convincing. Tell Claude both who the readers are and what they value. Foundation officers care about cost-effectiveness and scalability. Board members need strategic insights and risk assessment. Individual donors respond to personal stories and community impact. A line in your prompt is enough, such as: "This report goes to foundation program officers, who care about cost-effectiveness and scalability." For a board audience, name strategy and risk instead, and for individual donors, name stories and community impact.